# Two platforms, one model list: reading adaptive thinking availability

Availability for Claude's adaptive thinking has two parts: where the feature runs, and which data-handling terms it qualifies for. Adaptive thinking is the mode in which Claude chooses, request by request, whether to reason and for how long, with no token budget set by the developer.

## Where it runs

Claude Models on Google Cloud (Google managed) and Microsoft Foundry (hosted on Anthropic) have identical coverage. Each makes adaptive thinking available through the Messages API for the same 17 models. Six are Opus models: Claude Opus 5.6, Claude Opus 5.5, Claude Opus 5, Claude Opus 4.8, Claude Opus 4.7, and Claude Opus 4.6. Four are Sonnet models: Claude Sonnet 5.6, Claude Sonnet 5.5, Claude Sonnet 5, and Claude Sonnet 4.6. Claude Fable 5.2, Claude Fable 5.1, and Claude Fable 5 make three more, matched by Claude Mythos 5.2, Claude Mythos 5.1, and Claude Mythos 5. Claude Haiku 5.5 completes the list.

The words in parentheses are part of each platform's name. A model found on the Google-managed list will also be found on the Anthropic-hosted Foundry list, but Microsoft Foundry (hosted on Azure) has a separate, shorter one.

## Which data-handling terms apply

Adaptive thinking has two eligibility statuses, and both apply to one endpoint, `/v1/messages`.

Zero data retention (ZDR) is the first. The feature is eligible, with a qualification: restrictions apply to Covered Models. A statement that adaptive thinking supports ZDR is incomplete without that condition.

HIPAA readiness is the second, and its status is simply eligible. No endpoint other than `/v1/messages` is named as applicable for either status.